**Decision guide: which kind of eval to use for a commerce agent**

An eval is a test of agent behavior run before a change is deployed. The advice here is from Anthropic's "A guide to the anatomy of effective commerce agents," dated September 2, 2026.

**If the goal is to measure, use a snapshot.** The model's API is stateless, so the agent's output is a function of the system prompt, the tools, and the messages array. Any state a conversation can reach can therefore be built directly. A case consists of constructing that state, appending the test user message, and letting the agent run.

**If the goal is to find gaps, use a simulated user.** In this setup a second model plays the user and a judge grades the whole conversation. The guide finds it useful for spotting missing coverage and for a general vibe check. It calls the method poor for measurement, because two interacting non-deterministic systems need larger samples, cost more per trial, are harder to judge, and yield failures that are hard to attribute. Each case discovered this way should be rewritten as a snapshot.

**When choosing what to grade, pick the outcome.** That means the final state and the rendered response, including the arguments of the last write. In most cases the guide advises against grading the path the agent took, since such tests are brittle and restricting.

**When choosing a starting state, include the preconditions of the failure.** According to the authors, most teams do not properly test the injected state. A behavior may emerge only after a busy first turn with several tool calls, or after an earlier contradiction in the session. In that situation a clean-state case passes on every config and provides no meaningful data.